`fallbacks` and `speed` have special rules in a Claude API retry that redeems a fallback credit token, the token a refusal returns under the fallback credit beta. The `fallbacks` field must be removed from the retry. The setting `speed: "fast"` can be removed but can't be added, and it can stay only where the fallback model has fast mode.